Each time Claude Code adjusts the tax calculations in Fatima's payroll library, she runs a few sample salaries by hand and reports which ones broke. She wants Claude to catch those breaks as it goes.

A test suite does that job. Given one, Claude Code can continuously validate its work against it during the coding phase. Fatima's project has few tests so far, and Claude can write tests for her.

One check comes before the handoff: she must make sure the tests are a reliable source of truth, to avoid false positives, where tests pass although the code is wrong. Fatima reads through the tests, compares their expected figures with salaries she has worked out herself, and then lets Claude validate against the suite.